**Q: I assumed that when a model patches a vulnerability, it always fixes the underlying cause. Is that safe to assume?**

No. Anthropic's guide "Using LLMs to secure source code" (May 27, 2026), written about securing code with Claude Opus, warns that models may address a finding narrowly, at the specific call site where it was reported, instead of at its root cause. A call site is one place in the code where the flawed logic gets invoked, while the root cause is the underlying defect itself. The remedy that the guide offers is inexpensive: simply prompting the model to identify and fix the root cause can be effective.